**Letting Claude reach new GitLab projects without another grant**

Claude Tag works in the GitLab groups and projects where its account is a member. An admin who wants newly created projects to be reachable with no extra step, and who would prefer not to repeat the grant for each project, should add the account to the group that holds those projects. Granting membership at the group level covers new projects in the group and is usually less work than per-project grants.